**Q: Zoom Video SDK on web: `renderVideo()` is the call for showing a camera feed, right?**

No. The `build-zoom-video-sdk-app` skill, part of the partner-built Zoom plugin in anthropics/knowledge-work-plugins, says to use `attachVideo()` and not `renderVideo()`. Start your camera first, then attach the video for a given `userId`. The call returns an element that you append to the DOM yourself, and `detachVideo()` removes the video when you are done. Here `stream` is the media stream from `client.getMediaStream()`, which only works after `join()`, and `VideoQuality` is imported from `@zoom/videosdk`:

```javascript
import { VideoQuality } from '@zoom/videosdk';

await stream.startVideo();

const element = await stream.attachVideo(userId, VideoQuality.Video_360P);
container.appendChild(element);

// Detach when done
await stream.detachVideo(userId);
```